To show the latest activity first, Kenji's dashboard reads session transcripts newest-first. It works until it meets one enormous session, where a page returns a 400 through all five of his automatic retries.

On very large sessions, the Claude Compliance API's local session messages endpoint returns a 400 for pages that are too large to read. This happens far more often with `order=desc`, and retrying does not help. Kenji should read the session oldest first from its first page, omitting both `order` and `page`:

```
GET /v1/compliance/apps/sessions/local/{local_session_id}/messages
```

He then follows `next_page`, passing each token as `page`, and his dashboard can reverse the turns for display. Rarely, an oldest-first page returns the same 400. In that case Kenji contacts Anthropic support and quotes the `request-id` response header from the failed call.